Ravi organizes a community of open-source contributors who meet on Zoom. He wants searchable notes of what was said, and he also wants to gauge the mood of the typed comments that scroll by during each call. He asks whether his server has to work with audio to do either job.

Both jobs can start from text. The `zoom-rtms` skill in the partner-built Zoom plugin for Claude lists transcript and chat as separate media types in Zoom Realtime Media Streams (RTMS), and each is delivered as JSON text. Transcripts are listed for meeting notes, search, and compliance. Chat is listed for archiving and sentiment analysis.

Ravi's backend would use the transcript stream to produce the notes and the search feature. It would use the chat stream for the mood reading, which is sentiment analysis, and could archive the messages from the same data.